**Q: I withdrew a tool at turn 12 with `tool_removal`, and turn 12 has now been summarized. Is the tool still withdrawn?**

Look at the `compaction` block for a `tool_changes` field. In Claude API on-demand compaction (beta `compact-2026-09-04`), that field decides the outcome.

If it's present, the net tool changes from the summarized messages carry over by themselves, provided you return the block unmodified with the `inline-tools-2026-09-15` header. Re-declare nothing in that case.

If it's absent, the summarized `tool_addition` and `tool_removal` blocks stop applying on the first request that starts with the block (the adopting request). Declare them again in a `role: "system"` message placed directly after that request's new `user` turn, and keep it there.